**Q: Our developers are on the latest Claude Code, and I added one of its new settings to our Claude apps gateway policy. Now the gateway won't boot. Shouldn't the client version be what matters?**

The gateway's version matters here. The Claude apps gateway validates each policy's `code` or `cli` settings with the schema bundled in its own installed version. A top-level settings key introduced by a newer Claude Code release is unknown to an older gateway, and an unrecognized top-level key fails boot with an error that names it, whatever your clients run.

Upgrade the gateway first, then add the key to the managed config. Open parts of the schema, such as `env`, `pluginConfigs`, and keys nested under `permissions`, accept arbitrary values. Once the gateway starts, smoke-test the new policy on a single client before you roll it out.